# Review: team onboarding notes for Claude Code plugins

The draft below tells new hires how to get the team's Claude Code plugins. The company's managed settings permit the internal git host by hostname in the `strictKnownMarketplaces` allowlist and set `disableSideloadFlags`.

```text
1. In Claude Code, run: /plugin marketplace add owner/repo
2. If that fails, clone the repo and start claude with --plugin-dir.
3. Marketplaces you added earlier keep working as before.
```

**Step 1: change required.** The `owner/repo` shorthand points at github.com, and the repository is on the internal host. Claude Code will refuse with a "blocked by enterprise policy" message and a `Tip:` that the shorthand assumes github.com. Give the full URL:

```text
/plugin marketplace add git@git.example.com:owner/repo.git
```

**Step 2: remove.** `disableSideloadFlags` turns off `--plugin-dir`, along with `--plugin-url`, `--agents` and `--mcp-config`, so Claude Code exits at startup. The notes should tell people to load the plugin from an approved marketplace, or to ask the administrator to remove the setting. Add a line for Xcode users: if the message appears in Xcode, whether it names `--mcp-config` or `--plugin-dir`, they should ask the administrator to allow Xcode's MCP server.

**Step 3: inaccurate.** Claude Code applies the marketplace policy on every refresh, not only when a marketplace is first added. One that was added before the policy became more restrictive, and that the policy no longer permits, stops refreshing. Suggested wording: "A marketplace you added earlier stops refreshing if the current policy blocks it."